**Why individual tool calls ask for permission during an auto mode session**

Permission prompts for single tool calls can appear in a Claude Code session even though auto mode is on. One cause is a manual approval that followed repeated blocks from the auto mode classifier. This happens with Code Mode, an experimental feature where Claude makes its tool calls from JavaScript that it writes. After such an approval, expect possible prompts about two groups of calls: those in the code you just approved, and those in code that started earlier and hasn't finished yet.